# How to add a hook to a Claude Code plugin

A hook is an event handler that runs automatically when a Claude Code event occurs. These steps follow the plugin-structure skill, part of the plugin-dev plugin in Anthropic's `anthropics/claude-plugins-official` repository.

1. **Choose where the configuration lives.** Hooks are written in JSON, either in `hooks/hooks.json` or inline in the plugin's manifest, `plugin.json`.
2. **Pick an event.** The skill lists nine: PreToolUse, PostToolUse, Stop, SubagentStop, SessionStart, SessionEnd, UserPromptSubmit, PreCompact and Notification.
3. **Write the script.** In the skill's example layout, scripts go in `hooks/scripts/`, next to `hooks/hooks.json`. Give each script a descriptive kebab-case name (lowercase words joined by hyphens) with a fitting extension, such as `validate-input.sh` or `generate-report.py`. Markdown documentation follows the same style (`api-reference.md`), but configuration files keep the standard names `hooks.json`, `.mcp.json` and `plugin.json`.
4. **Connect the event to the script.** The event name is a key whose value is an array, and each entry in the array holds a `matcher` and a `hooks` list:

```json
{
  "PreToolUse": [{
    "matcher": "Write|Edit",
    "hooks": [{
      "type": "command",
      "command": "bash ${CLAUDE_PLUGIN_ROOT}/hooks/scripts/validate.sh",
      "timeout": 30
    }]
  }]
}
```

5. **Check the path.** The command reaches the script through the `${CLAUDE_PLUGIN_ROOT}` environment variable. The skill says never to substitute a hardcoded absolute path (`/Users/name/plugins/...`), a path relative to the working directory (`./scripts/...` in commands) or a home directory shortcut (`~/plugins/...`).
6. **Enable the plugin.** Registration is automatic at that point, and the hook then executes whenever its event fires.